**`pptx`, `xlsx`, `docx` and `pdf`: Skill identifiers in the Claude API**

These four identifiers name the pre-built Agent Skills that Anthropic provides in the Claude API. An Agent Skill extends Claude with specialized expertise for a kind of task.

- `pptx` is the PowerPoint Skill, which creates and edits presentations.
- `xlsx` is the Excel Skill, which creates and analyzes spreadsheets.
- `docx` is the Word Skill, which creates and edits documents.
- `pdf` is the PDF Skill, which generates PDF documents.